**Does the Anthropic SDK guard against non-streaming requests that would run too long? And what if I still want a single response object?**

It does. For non-streaming Messages API requests, the Anthropic SDK validates that the request is not expected to exceed a 10-minute timeout.

You can keep the single-object style for a long request. Open a stream and let the SDK consume it on your behalf, without handling events one by one. When the stream finishes, the SDK returns the complete `Message` object, identical to the one that a non-streaming call returns. In the Python SDK, you open the stream with `client.messages.stream(...)` and collect the result with `stream.get_final_message()`. Code that reads `message.content` afterward sees the same shape either way.